A home-renovation advice bot saves only the reply text of each answer into its history. Its developer has turned on automatic summarizing of long chats and wonders what must be stored so that later requests build on the summary.

With threshold compaction, a beta feature of the Claude Messages API (header `compact-2026-01-12`), the summary arrives as a `compaction` block within `response.content`. Saving only the text leaves that block out. To continue from the summary alone, append the whole content after every request, as in this Python SDK code:

```python
response = client.beta.messages.create(
    betas=["compact-2026-01-12"],
    model="claude-opus-5-6",
    max_tokens=16000,
    messages=messages,
    context_management={"edits": [{"type": "compact_20260112"}]},
)
messages.append({"role": "assistant", "content": response.content})
```

Any `compaction` blocks are then included automatically. Keep sending the `compact_20260112` edit on later requests, because a request that contains a `compaction` block without the edit returns a 400 error.